`permissions.denyInsteadOfPrompting`, the Claude Code setting that denies a tool call instead of waiting at a permission prompt, is available from Claude Code 2.1.319. It works in six places: terminal sessions, `-p` runs, the VS Code extension, local desktop sessions, subagents, and agent teams. In each of them, setting it to `true` means that a call that would have waited for the user's approval is denied and the turn continues.